Oskar teaches a programming workshop with his terminal on the projector. He likes to leave an earlier explanation on screen while he sends Claude the next request, but the view starts chasing new output again once he sends a message or scrolls to the bottom.

He is seeing auto-follow in Claude Code's fullscreen rendering, the research-preview mode started with `/tui fullscreen`. Auto-follow keeps the newest output in view, and scrolling up pauses it so new output doesn't pull the view down.

For a pause that lasts, he changes a setting. He opens `/config` and sets Auto-scroll to off. With Auto-scroll off, auto-follow stays paused after he sends a message and after he scrolls to the bottom, which suits a class that is still reading the previous answer.